**Context method errors in email-agent listener handlers**

Context methods, such as `context.archiveEmail()`, are the calls that a listener handler uses to act on email in the Claude Agent SDK email-agent demo (TypeScript). Handlers should deal with errors from these methods themselves by wrapping the calls in try-catch. This example logs the failure and sends the user a low-priority notification:

```typescript
export async function handler(email: Email, context: ListenerContext): Promise<void> {
  if (!email.from.includes("important@email.com")) return;

  try {
    await context.archiveEmail(email.messageId);
    await context.notify("Email archived successfully");
  } catch (error) {
    console.error("Failed to archive email:", error);
    await context.notify("Failed to archive email", { priority: "low" });
  }
}
```